An organization owner who pulls usage with a script through the Analytics API may want to check the numbers on screen in the Claude government organization admin portal. Comparing against **Overview** can show a mismatch, since its totals can differ from the API's. The view that matches the API for the same days is the **Breakdown** tab of the **Analytics** page, which is in beta.